Amara runs a small Model Context Protocol (MCP) server for her lab's inventory and has nowhere to host image files. She wants a logo beside her tools and wonders whether she must set up a web host just for one picture.

She does not. In MCP proposal SEP-973 (created 2025-07-15, status Final), an icon can be either an icon URL or a base64-encoded data URI, which carries the image data inline. The TypeScript interface is:

```typescript
export interface Icon {
  src: string;
  mimeType?: string;
  sizes?: string;
}
```

Only `src`, a standard URI pointing to an icon resource, is required; `mimeType` and `sizes` are optional. Amara encodes her PNG in base64 and puts the data URI in `src`. SEP-973 shows the design as accepted, so she compares this shape with the current MCP specification.